**Q: `DEV_JWKS_PATH` looks like a harmless dev convenience in the Claude in Office Python bootstrap server. Fine to leave it set when we deploy?**

No. The README for the Python reference server in anthropics/financial-services warns never to set `DEV_JWKS_PATH` in a deployed environment. Setting it makes the server trust a self-issued signing key instead of Microsoft's, which is what allows local testing with a fake token from `mint_dev_token.py`. With the variable set, the server refuses to start unless it is bound to `127.0.0.1`. Its place is the local run:

```bash
DEV_JWKS_PATH=dev_jwks.json python app.py &
```

Against a real Entra tenant, export your tenant's GUID as `TENANT_ID` and start the server with plain `python app.py`.